**Worked example: following one order with the Revolut X plugin**

Suppose a trader has added Revolut X, the plugin tagged "Manage your crypto portfolio" in the Claude marketplace on claude.com, and is signed in. The plugin lets Claude look up that user's exchange balances and working or finished orders, and inspect one order together with its fills. A fill is an executed trade that completes some or all of an order. The steps below match each request to the tool whose name fits it.

1. The trader asks, "What am I holding on the exchange?" The balance tool is `revx_get_balances`.
2. Next comes, "Which of my orders are still working?" That points to `revx_get_active_orders`.
3. To see orders that have finished, the fitting tool is `revx_get_historical_orders`.
4. The trader picks out one order and wants a closer look, which corresponds to `revx_get_order`.
5. A question about how that order was filled corresponds to `revx_get_order_fills`.

These five make up the plugin's order and balance tools.

Finally the trader says, "Cancel that order and put in a new one." The plugin cannot carry out this request. Its listing states that it does not place, replace or cancel orders, and all of its tools share the `revx_get_` prefix and only look up or read data. Claude can report on the order through the plugin, but any change to the order has to be made outside it.